**`environment_id` takes two kinds of ID**

`environment_id`, labeled **Environment** in claude.ai, sets where Claude Tag sessions run. The Claude Tag API, in beta and limited to Claude Enterprise organizations, handles written values this way:

| Value written | Result |
| --- | --- |
| `env_` ID of an active environment | Accepted |
| `ccpool_` ID of a self-hosted runner pool | Accepted |
| Archived environment | `400` |
| Environment or pool the organization doesn't have | `404` |

A restricted pool is subject to separate rules.